# Comparing four state enums in the Zoom Video SDK for Windows

The Zoom Video SDK for Windows expresses several kinds of state as C++ enums. Four of them are compared below, with names as given in the Windows API reference of the partner-built Zoom plugin for Claude (anthropics/knowledge-work-plugins).

| Enum | Values | Prefix | Suffixes |
|---|---|---|---|
| `ZoomVideoSDKLiveTranscriptionStatus` | 2 | `ZoomVideoSDKLiveTranscription_Status_` | `Stop`, `Start` |
| `RecordingStatus` | 5 | `Recording_` | `Start`, `Stop`, `Pause`, `Connecting`, `DiskFull` |
| `ZoomVideoSDKNetworkStatus` | 5 | `ZoomVideoSDKNetworkStatus_` | `Good`, `Normal`, `Poor`, `Bad`, `Connecting` |
| `ZoomVideoSDKSessionLeaveReason` | 6 | `ZoomVideoSDKSessionLeaveReason_` | `EndByHost`, `HostEndForAll`, `KickedByHost`, `Timeout`, `SessionIdleTimeout`, `Default` |

Live transcription is the smallest of the four, and it lists `ZoomVideoSDKLiveTranscription_Status_Stop` before `ZoomVideoSDKLiveTranscription_Status_Start`. Recording also has start and stop values, declared in the opposite order as `Recording_Start` and then `Recording_Stop`, and it adds `Recording_Pause`, `Recording_Connecting` and `Recording_DiskFull`.

A connecting value appears in two of the enums, as `Recording_Connecting` and as `ZoomVideoSDKNetworkStatus_Connecting`. The other four network values run from `Good` through `Normal` and `Poor` to `Bad`.

Leave reasons form the longest list. Three names mention the host (`EndByHost`, `HostEndForAll`, `KickedByHost`), two mention a timeout (`Timeout`, `SessionIdleTimeout`), and `Default` comes last.

Prefixes follow different patterns. The network and leave-reason values repeat the enum name followed by an underscore. Recording values use the shorter `Recording_`, and the transcription values place an extra underscore before `Status`, which the enum's type name does not have.